Lengthy reasoning takes time, and on the Claude API that time can exceed what the 5-minute prompt cache lasts. A developer whose long-thinking tasks lose their cache hits for this reason needs cached content that lives longer than the task does. The feature that preserves hits across these tasks is the 1-hour cache duration.